Before touching the browser, a golf tee-time app validates every tool call from Claude against a schema its developer wrote by guessing. The schema demands a field inside `input` saying which operation to perform, and it rejects every call that arrives.

The browser use tool (`browser_toolset_20260801`) identifies the operation elsewhere. Each operation is a member tool, and its name appears in the block's `name`. The block also carries `"toolset_name": "browser"`. Its `input` contains that member's parameters and nothing more, so there is no `action` field to look for:

```json
{
  "type": "tool_use",
  "id": "toolu_01UvHU5cDyTZ2vXKf5wCkPqR",
  "name": "read_page",
  "toolset_name": "browser",
  "input": { "filter": "interactive" }
}
```

A Messages API response carrying such blocks, from `claude-opus-5-6` for example, has a `stop_reason` of `tool_use`. The validator should select a parameter schema from the pair of `toolset_name` and `name`.